Planning a deployment around code-filtered search results narrows the platform choice. That capability, dynamic filtering, is offered on the Claude API, Claude Platform on AWS, Claude Models on Google Cloud (Anthropic managed), and those Microsoft Foundry deployments that are hosted on Anthropic. Searching in basic form reaches further: Claude Models on Google Cloud (Google managed) and the Microsoft Foundry listing both name only `web_search_20250305`, without filtering. Counted together, five platforms have stable support for Claude's web search tool.